Besides `upload` and `download`, the Files API client in the Anthropic Rust SDK, reached with `client.files()`, has three methods for managing files. `list` lists files, `retrieve_metadata` returns a file's metadata, and `delete` removes a file. That makes five methods in total, and none of them calls for a beta header in Rust.